**Reviewing and rejecting a plan in VS Code with Claude Code**

So that Claude can revise a rejected plan, Claude Code 2.1.47 keeps the plan on view in VS Code after a rejection rather than closing it. A reviewer also sees the content refresh on its own as Claude iterates, and cannot comment until the plan is ready for review. All three behaviors belong to the VS Code plan preview.